Tomás, a backend developer, asks Claude Code which changes landed in a library's latest release. He sees a search happen and then a separate page read, and he wonders why Claude didn't get everything in the first step.

The two steps use two different built-in tools. WebSearch sends a query to Anthropic's web search backend, and what comes back is a list of result titles and URLs. It never opens the pages behind those links. To learn what a result actually says, Claude follows up with WebFetch, the tool that reads a web page. So when Tomás wants the contents of the release notes and not just their address, the normal pattern is a WebSearch call to find the page and a WebFetch call to read it.